**Q: Which setting points Claude Desktop at a GCP service-account key?**

For Claude Desktop on 3P (third-party inference provider) deployed with Google Cloud's Agent Platform, formerly Vertex AI, the configuration key is `inferenceVertexCredentialsFile`. It is a string, available since version 1.2581.0, and it takes the full path to a service-account JSON file. When you leave it unset, Application Default Credentials are used.

The key file has to be present on each device. It is a long-lived secret, and Cloud Audit Logs show the shared service account rather than individual users. That makes it the simplest way to start a proof of concept or serve a single team, but it is not recommended for a broad rollout.